Suppose a finance team wants a commentary draft waiting whenever a new budget-vs-actuals export lands in its SharePoint Close folder. Each weekday at 8:00 AM, Claude can look for an export added since 8:00 AM the previous weekday and, on finding one, run the saved `/variance-commentary` skill for cost center 410 and the month covered. The output is a doc ordered like `commentary-template.docx`, with nothing sent or posted. This setup is a scheduled task. It suits only an export the team doesn't consider sensitive, and the named folder and files must be reachable through your connectors.